A nurse has his eye on one jacket and is not sure what to wear with it, while his sister needs something for a holiday party next month. Both requests fit J.Crew's Style Advisor, the Claude-based AI stylist that launched on JCrew.com on November 12, 2026. The nurse can start with a single item and get suggestions for the pieces that complete the look. His sister can instead say where she is going and get recommendations for it; a vacation, a holiday party and a wedding are examples of such occasions. One path begins with a garment and the other begins with an event, and Style Advisor supports either starting point.